`skill_display_name`, which supplies a readable name when `skill_name` is an opaque id, can be null for several reasons in the Claude API's Get Skill Usage response (`GET /v1/organizations/analytics/skills`, Claude Enterprise plan, `read:analytics` scope). Besides most members' own skills, it is null for Anthropic-provided plugin skills, which are not resolved, and for an organization skill or plugin whose name can no longer be found, such as one since deleted. It is also null when `skill_name` is already a display name or when display-name resolution is not enabled for the organization.